A former accountant, new to equity research, has four tables in front of her: margins by year, sales split by product, sales split by region, and a grid of company values under different assumptions. She is unsure how to draw each one.

The chart-type guide in Task 4 (Chart Generation) of the initiating-coverage skill, part of Anthropic's anthropics/financial-services repository, matches data to form. Line charts are for time-series trends such as revenue, margins and stock price. Stacked area charts suit revenue by product and market size composition. Stacked bar charts handle revenue by geography and quarterly breakdowns. Heatmaps are used for DCF (discounted cash flow) sensitivity and correlation matrices.

Her margins become a line chart, the product split a stacked area, the regional split a stacked bar and the value grid a heatmap. The last three are among the skill's four mandatory charts.